"I've declared plenty of custom tools in the Anthropic Go SDK with `OfTool`, a name and an input schema. I assumed the advisor tool goes in the same slot, but I don't know what schema to give it. What am I missing?"

The advisor tool (beta) has its own slot. `anthropic.BetaToolUnionParam` has a dedicated variant, `OfAdvisorTool20260301`, which holds an `&anthropic.BetaAdvisorTool20260301Param{}`. Its `Model` field names the advisor model. The request then turns the feature on with a constant in `Betas`:

```go
Tools: []anthropic.BetaToolUnionParam{
    {OfAdvisorTool20260301: &anthropic.BetaAdvisorTool20260301Param{
        Model: "claude-opus-5-6",
    }},
},
Betas: []anthropic.AnthropicBeta{anthropic.AnthropicBetaAdvisorTool2026_03_01},
```

Both fields belong to `anthropic.BetaMessageNewParams`. The date is written differently in the two places: `20260301` in the variant and type names, `2026_03_01` in the constant. The advisor must be >= the top-level model, or the API returns 400.